**Anyone with IdP group** is how Claude for Government lists an identity provider group rule among a tenant's sign-in rules. Changing such a rule affects existing members: if a tenant administrator removes it or moves it lower in the list, people already in its organization can be moved at their next sign-in. Sign-in rules run each time a person signs in and the first match wins, so another rule may then apply to them.